Your environment, not Anthropic, holds the images and files produced while Claude clicks and types its way through a desktop task. The reason is that the tool runs on the client side: your application takes each screenshot and decides where and how to store it. This arrangement makes the computer use tool eligible for zero data retention on `/v1/messages` requests with the `computer` toolset or tool. The eligibility carries one qualification, which is that restrictions apply to Covered Models.